**Why Claude Code wrote a local HTML file instead of giving a link**

You asked Claude Code for a page on claude.ai and received an HTML file on disk, or a message that publishing isn't possible. That outcome means a requirement was missed. Check the plan, how the session is authenticated, the model provider, the organization's policy, its encryption key setup, and the surface you're running on. All six must be satisfied together for Claude Code's artifacts feature to publish.